**Footnote text for a Claude adoption dashboard**

These notes sit under the panels fed by the Claude Enterprise Analytics API. They all trace to November 20, 2026, when a new rule for counting a chat in Chat and Cowork unified as a session began a gradual rollout. "Reached chats" means chats that the rollout had already converted.

**All panels.** The API did not reveal whether a given chat was on the old rule or the new one, so we cannot filter by it. Activity from before a chat was reached was left as originally counted.

**Skills panel.** In reached chats, the API did not receive the names of some skills that Anthropic did not make, a group that includes skills we wrote. In List User Activity, `distinct_skills_used_count` could omit them, so the total across the `chat` and `sessions` objects of `chat_cowork_unified_metrics` could be lower. In Get Skill Usage, spend for those skills could omit reached chats: `estimated_overage_spend` could be lower, and `attributed_list_price` could be lower or `null`.

**Plugins panel.** The row labeled `third-party` comes from the `plugin_name` field of Get Plugin Usage. It could contain plugins that we built, because some names of plugins not made by Anthropic were missing for reached chats.

**Connectors panel.** In Get Connector Usage, `individual_auth_distinct_user_count` and `managed_auth_distinct_user_count` could skip some users of reached chats and read low. A fix announced on November 23, 2026 restored most of those users for most organizations, for data dated November 19, 2026 (UTC) and later.

**Remaining counts.** Other figures from the connector, skill, and plugin usage endpoints could be higher or lower after the change.